A developer tries Anthropic's orchestration mode example for the Claude API on her recipe app. She launches the Python script from her downloads folder, and the agents' shell commands find none of the app's files.

The example executes the `bash_20250124` tool locally, in the directory it was launched from. Pointing it at a project means starting it there, so she changes into the recipe app's folder and runs the script from that location. The normal path sets:

```python
WORK_DIR = os.getcwd()
```

The handler then passes `cwd=WORK_DIR` to `subprocess.run`.

One environment variable changes this. When `DOC_TEST_MODE` is set, bash gets a throwaway fixture directory, made with `tempfile.mkdtemp(prefix="orchestration-")`, that holds a small `sample.py` and is removed on exit. That setting serves an automated test harness. If the agents see only `sample.py`, she should unset `DOC_TEST_MODE`, which stays unset for ordinary runs.